Wi-Fi in a used bookstore's basement cuts out while a cataloging app is streaming a JSON record for a box of paperbacks. The app's network layer wants to resend the same request.

For an ordinary continue request on a message thread, the Claude API beta (header `message-threads-2026-08-12`) that stores conversations on the server, resending after a drop before `message_stop` is the normal first step. A request with a JSON output format or a strict tool follows another rule: treat the dropped stream like output that doesn't match the schema.

Run none of the response's tool calls and don't continue the thread, even if the API stored the response. Send a create request with `system`, `tools`, and the conversation from your own copy, omitting the interrupted response and ending with your last message:

```json
"thread": {"type": "create"}
```